Being able to display an advisor's plan to your users does not mean you may edit it before the next request. On the Claude Messages API, the beta advisor tool (header `advisor-tool-2026-03-01`) requires plaintext and encrypted result blocks alike to be sent back unchanged. Claude Opus 4.8 (`claude-opus-4-8`), when advising the executor model that performs the task, produces the readable kind, whose type is `advisor_result` and whose advice is the `text` string inside `content`:

```json
{"type": "advisor_tool_result", "tool_use_id": "srvtoolu_abc123", "content": {"type": "advisor_result", "text": "..."}}
```